Part 2 of the employment-legal plugin's cold-start interview, in Anthropic's claude-for-legal repository, has Claude request two kinds of existing material. First comes any shared playbook, escalation matrix or delegation-of-authority policy set at the team or department level; this serves as the baseline, and the user's personal overrides are asked about separately. Second, Claude asks for a termination checklist, severance template, offer-letter template or existing review-trigger playbook, from which it is to extract triggers and escalation points so the user does not have to describe them.